The comps-analysis skill in Anthropic's financial-services repository lists three valuation red flags for a comparable company analysis. One is valuing companies with negative EBITDA on EBITDA multiples; the skill says to use revenue multiples for them instead. Another is a P/E (price-to-earnings) ratio above 100x when there is no hypergrowth story to support it. The third is margins that don't make sense for the company's industry.